Temper, Datadog's kernel for agent-written specifications, rests on the idea that each artifact should be small enough to fit in a person's head. Anthropic's July 21, 2026 article on Temper says high-assurance software, such as aviation and financial systems, has been built this way for decades. It adds that reaching that rigor with humans cost too much for general software until agents entered the picture.